A clinical coding reviewer keeps seeing the same borderline situation in one payer's claims. No query can settle it, because each case needs judgment, yet it comes up so often that he wants the reasoning captured without asking a developer to change code.

The fraud-detection skill in Anthropic's anthropics/healthcare repository handles this with an adjudicate-time check. It is a markdown file, used when a pattern needs judgment but recurs enough to codify, and it lives here:

```
$CLAUDE_HEALTHCARE_DATA/fraud-detection/checks/
```

The skill's adjudicate and synthesize prompts read this directory. Adjudication is the stage where Claude weighs the judgment calls that deterministic rules can't make. Because the prompts pick up what the directory holds, checks accumulate per payer without code changes. The reviewer's recurring case becomes one more markdown file in that folder.